The Miro plugin, listed in the Claude plugin marketplace, connects Claude Code directly to a user's Miro boards. Its listing describes the connection as secure access to those boards. Once the plugin is in place, Claude can read board context, create new boards, and generate diagrams, docs and tables. It can also turn designs into code, all from within Claude Code.